A junior security analyst reviewing a proxy notices an option whose name plainly says it turns certificate checking off. He wants to report it, along with every pairing that includes it, as a dangerous mix of settings.

Under the Configuration Interaction Audit, stage 3 of the attack-surface-analysis skill in the Claude Security plugin for Claude Code, none of those reports would count. A self-describing disable switch is of no interest, alone or in any combination, because its effect is the documented intent. Findings are exclusively joint effects the developer did not intend.

The target is the implicit interaction. One example is enabling two features where something about one makes the other unusable while leaving its code reachable. Another is enabling two features where one implicitly disables a security-sensitive part of the other.